Asking Claude Opus 5.6 a single question from PHP takes a model ID, a token limit and a list of messages. In Anthropic's PHP SDK these are named arguments with camelCase spelling, so the limit is written `maxTokens: 16000`. With `$client` holding an `Anthropic\Client`, all three go to the `messages->create` method:

```php
$message = $client->messages->create(
    model: 'claude-opus-5-6',
    maxTokens: 16000,
    messages: [['role' => 'user', 'content' => 'What is the capital of France?']],
);
```